**We've piled up hundreds of archived Claude Platform workspaces from old experiments. Are they using up our quota?**

They aren't. The default maximum is 1,000 workspaces per organization, and the count excludes archived workspaces as well as the default workspace. An organization with 600 archived workspaces and 200 additional active ones is therefore at 200 of 1,000. If you do reach the limit, the next attempt to create a workspace returns a `400` error with the message `Workspace limit reached`. The figure of 1,000 is a default, and your account team is who to contact if you need more.